**Delete the stored CA** is where you start over if the fingerprint hasn't changed after replacing a setup-created certificate authority (CA) on a Claude Enterprise MCP tunnel. Revoke nothing, and recheck the procedure's conditions first; on Helm, for example, `setup.skip` must not be `true`. That deletion can't be undone, so run setup immediately afterward. If the fingerprint did change, wait until no old pod is left (Helm) and every added host has the new server certificate (Docker Compose), then test with a tool call.